"Spring projects are booking up" beats "Don't miss out!" as a subject line, because the rule calls for specific subjects of 50 characters or fewer with no clickbait. A preheader of up to 90 characters adds to the subject instead of echoing it. The plain-prose body, 100 to 250 words long, moves from a worthwhile first line through one or two substantive paragraphs to one call to action and a sign-off. Claude writes all of it, without Canva, under the canva-creator skill of Anthropic's small-business plugin.